**No pairing code because a permission was never granted**

During Claude Tag setup, sending `@Claude connect` in Slack normally returns a pairing code, which Claude's messages also call a link code. If the workspace approved the Claude app before a required permission was part of it, Claude can withhold that code until a Slack admin approves the updated permissions or reinstalls the app. The reply in that situation names what is lacking: "This workspace's Claude app installation is out of date — it hasn't granted the [permission name] permission(s)".